Planning trips with friends is supported by six friend tools in one Claude marketplace plugin. Four share the prefix friend_request_, namely friend_request_send, friend_request_resend, friend_request_accept and friend_request_decline, while the other two are friends_list and friend_requests_pending. They are part of Tineo, the service that gathers travel plans into itineraries shared among companions.